**Reading a `plugin_marketplace` object: questions and answers**

The Claude Enterprise Plugins API describes a marketplace, the place where plugins are held, with an object like this one:

```json
{
  "type": "plugin_marketplace",
  "id": "marketplace_01VbNcMxZaSdFgHjKlQwErTy",
  "name": "engineering-tools",
  "owner": { "type": "organization" },
  "source": "github",
  "sync_status": "success",
  "last_sync_ended_at": "2026-09-10T22:15:03Z",
  "last_sync_read_sha": "9fceb02d0ae598e95dc970b74767f19372d61af8",
  "default_installation_preference": "available",
  "created_at": "2026-06-12T08:45:00Z"
}
```

*What identifies it?* The `id` does. Sending an ID without `marketplace_` at the start yields `400`, and a prefixed ID that is unknown or owned by another organization yields `404`. The `name` never changes, and `owner` has the shape used on plugins.

*Where does its content come from?* Here `source` is `github`. The alternatives are `gitlab`, `public_git`, and `manual`.

*Did the latest synchronization work?* Yes, `sync_status` is `success`. It could also be `in_progress`, `failed_auth`, `failed_content`, `failed_limits`, or `failed_transient`. Before the first attempt it is `null`, and a `manual` marketplace never makes that attempt.

*What happened at 22:15:03 on September 10?* The latest attempt ended. The field would be set the same way after a failure. For a connected repository still awaiting its first synchronization, it shows when the marketplace was created.

*Are the served versions from commit `9fceb02d…`?* Not necessarily. That is only what the last synchronization read. Both `last_sync_read_sha` and `last_sync_ended_at` are `null` on unsynchronized marketplaces.

*What does `available` apply to?* Every plugin in this organization marketplace that lacks its own organization-wide setting takes it as that value. An organization marketplace whose default was never set shows `not_available`, and a personal marketplace shows `null`.